**Escalation contacts in Claude for Legal: one list for everything, or per plugin?**

Either arrangement works. The Company Profile template that all of Anthropic's Claude for Legal plugins share has a "Key people" part with two fields:

```
**GC / Head of Legal:** [Name]
**Escalation chain:** [Name → Name → Name, or "set per plugin"]
```

The first records the name of the general counsel (GC) or Head of Legal. The second records the escalation chain as a sequence of named people. An organization that wants one chain for all plugins writes the names there, and one that does not can enter "set per plugin" in place of the names.